**Keeping a conversation alive after its thread is lost**

An application using Claude API message threads (beta flag `message-threads-2026-08-12`) should keep storing its system prompt and every message locally, because recovery from a lost thread means uploading all of it again with `"thread": {"type": "create"}`. Do this only when the error code is `thread_not_found`, `thread_already_continued`, or `thread_continue_in_flight`; any other failure should propagate. In the Python SDK, the exceptions to inspect for those codes are `anthropic.NotFoundError` and `anthropic.BadRequestError`.

```python
def recovery_request(e, system, history):
    """e: a caught anthropic.NotFoundError or anthropic.BadRequestError"""
    details = e.body.get("error", {}).get("details") if isinstance(e.body, dict) else None
    if (details or {}).get("error_code") not in (
        "thread_not_found", "thread_already_continued", "thread_continue_in_flight"
    ):
        raise e
    return {"system": system, "messages": history, "thread": {"type": "create"}}
```